The `c` key, pressed during Claude Code login, copies the OAuth URL (the sign-in link) to your clipboard so you can paste it into a browser yourself. Use it when the browser doesn't open automatically, or when the URL wraps across lines in a narrow or SSH terminal and can't be clicked. In a remote or SSH session the browser may open on the wrong machine; copy the URL displayed in the terminal and open it in your local browser.